Workpaper requirements in the audit-support skill of Anthropic's finance plugin apply to every SOX control test. A workpaper, the document recording the test, should have five parts: control identification, test design, test execution, conclusion, and sign-off. The sign-off carries the tester's name and date and the reviewer's name and date. The skill also says that all testing workpapers and assessments should be reviewed by qualified financial professionals.